**Our notification banner holds a fixed number of characters, and Claude Opus 5.6 sometimes spills slightly over. Can a prompt make it fit every time?**

Nearly every time, but not always. Claude Opus 5.6 can go slightly over a word or character limit, and Anthropic offers system prompt text meant only for strict limits like yours. It begins:

```text
When you're given a maximum word or character count, by the user or in these instructions, aim for about 70% of it, because your replies come out longer than you estimate.
```

With the full sample text, nearly all replies in Anthropic's testing stayed within the limit, and most landed about 20 percent under it.

One exception remains. The text ends with "Go over a limit rather than leave out safety information," and the model can still exceed the limit for that reason. Leave the text out where a limit is loose.